Prompts, techniques and workflows said to work in production environments, as opposed to toy examples, make up the practical implementation guidance in an on-demand webinar about AI agents that run in the cloud. Alongside that guidance, the session looks at the infrastructure needed to build such remote agents at scale and the technical challenges involved. It comes from Augment Code and Anthropic and is titled "Scaling development with remote agents: Best practices and deep dive with Augment Code".